To rank PROJ-2 before PROJ-1 in Jira Cloud, a client lists PROJ-2 under `issues`, names PROJ-1 in `rankBeforeIssue`, and sends that body to `PUT /rest/agile/1.0/issue/rank`. To give an issue five story points, it sends `{"value":"5"}` with a `boardId` parameter to `PUT /rest/agile/1.0/issue/{idOrKey}/estimation`, and a `GET` on that same path reads the points. Anthropic's claude-tag-plugins repository covers both Agile API operations in its jira-api skill.

```
PUT /rest/agile/1.0/issue/rank
{"issues":["PROJ-2"],"rankBeforeIssue":"PROJ-1"}
```